**Q: The listener examples in the Email Agent Demo all seem to pass "haiku" to `callAgent`. I believe I can choose a different model there. True?**

True. In Anthropic's Email Agent Demo, `context.callAgent<ResultType>()` is the `ListenerContext` method for AI-powered analysis, and its `model` option accepts `"haiku"`, `"sonnet"` or `"opus"`.

```typescript
const result = await context.callAgent<ResultType>({
  prompt: "Your prompt with email content",
  schema: {
    type: "object",
    properties: { field: { type: "string" } },
    required: ["field"]
  },
  model: "haiku" // or "sonnet" or "opus"
});
```

The call takes two other options. The `prompt` holds the instruction and email content. The `schema` describes the result object, with `type: "object"`, its `properties` and the list of `required` fields. `ResultType` stands for the TypeScript type of that result.